**Q: One of our week-long sessions on self-hosted Claude Managed Agents ended for good mid-task. Could the sheer amount of event history be the cause?**

It could. The server caps how many bytes of one thread's events it reads into memory, and a turn that reads a larger thread ends the session permanently. The cap is `limits.max_event_read_bytes`, or `CMA_LIMITS__MAX_EVENT_READ_BYTES` in the environment. At its default of `0`, the server bases the cap on the container's memory limit. To see the number that your server uses, find the `event read limit` line in the startup log. A custom value should be 1 MiB or more. For longer sessions, though, raise the container's memory limit, because increasing only this setting can make the server run out of memory.